**Q: Our Claude Code background agents have to go through the company LLM gateway every time. I export `ANTHROPIC_BASE_URL` and the token in my shell. Is that enough?**

No. A gateway that exists only as a shell export doesn't reliably reach the background agents that Claude Code's supervisor hosts. When those agents must always route through the gateway, your organization's proxy to the model provider, put the values in the `env` block of a Claude Code settings file such as `~/.claude/settings.json`:

```json
{
  "env": {
    "ANTHROPIC_BASE_URL": "https://llm-gateway.example.com",
    "ANTHROPIC_AUTH_TOKEN": "sk-gateway-key"
  }
}
```

Use your gateway team's values, and keep the credential out of a project's `.claude/settings.json`, because that file is committed and shared with everyone who clones the repository.